**Did Claude-written descriptions move subscriptions at Scribd? By how much?**

Scribd reports a 7% increase. After the company added Claude-generated descriptions to its document pages, Steve Neola, Senior Director of Product at Scribd, said in Anthropic's case study: "We saw a 7% increase in the users who are viewing it that ultimately come to the site and then sign up and become subscribers." He linked the result to context. "Having the content right there at first glance gives the user more context about the particular document versus having to read through the whole thing," he said. The figure is Neola's, and it concerns descriptions placed on document pages.